A graduate student writing on job quality notices that most programs she finds work with big employers, and she asks who is looking at the smallest firms. Pacific Community Ventures (PCV), a Bay Area community lender, concentrates there. CEO and President Bulbul Gupta explained why to Anthropic in June 2026: half of working Americans are employed at small businesses, she said, and they are the hardest to reach. They lack big teams or HR resources, and a lot of economic mobility work is focused on medium and larger companies. PCV offers affordable capital and mentorship to owners who are largely lower and moderate income, so that, in Gupta's words, "they and their workers have economic mobility through the power of a good quality job."